**Q: New to Claude Code plugins. What's the smallest way to add a script and confirm Claude can actually run it?**

Create a `bin/` folder at the root of your plugin and save a script in it as `bin/hello-plugin`:

```bash
#!/bin/bash
echo "hello from my-plugin"
```

Mark the script executable from your shell:

```bash
chmod +x bin/hello-plugin
```

Next, load the plugin. In a session that's already running, `/reload-plugins` picks up the new component, or you can start a new session. Now ask Claude to run `hello-plugin`. No path is needed, because files in a plugin's `bin/` are on the Bash tool's `PATH` while the plugin is enabled. The Bash tool result shows the script's output, `hello from my-plugin`.